# Self-test: predict what the Claude API does with each `thinking` value

Each item pairs a model with a `thinking` setting in a Messages API request. Two modes appear. Adaptive thinking (`type: adaptive`) lets Claude decide when and how much to think. Manual extended thinking (`type: enabled`) is the legacy mechanism, driven by a `budget_tokens` number.

## Questions

1. `claude-opus-4-8`, with no `thinking` parameter.
2. `claude-opus-4-7`, with `{"type": "enabled", "budget_tokens": 6000}`.
3. `claude-sonnet-4-6`, with the same value and `max_tokens` of 16000.
4. `claude-opus-4-6`, with `budget_tokens` equal to `max_tokens` and no interleaved thinking.
5. `claude-sonnet-5-5`, with `{"type": "disabled"}`.

## Answers

1. Claude doesn't think. Claude Opus 4.8 and Claude Opus 4.7 have thinking off until the request sets `thinking`, and adaptive is the only kind they support.
2. A 400 error. Manual extended thinking isn't supported on Claude 4.7 and later models, so the fix is `{"type": "adaptive"}`.
3. The request is valid. Claude Sonnet 4.6 and Claude Opus 4.6 are off by default too, but once you set `thinking` they take either adaptive or manual. The 6000 is a target for the full thinking and not a strict cap, and it doesn't describe the length of the returned summary.
4. The values break a rule. `budget_tokens` must be less than `max_tokens` so that the response has room. Interleaved thinking is the exception.
5. A 400 error. Claude Sonnet 5.5 uses adaptive thinking when the parameter is omitted and rejects `disabled`. To turn off its up-front thinking, which precedes the response, send `{"type": "between_tools"}` with no other field, at `high` effort or below. Effort is set in `output_config`.